Cowork, as Anthropic describes it, is "Claude you can hand off work to, not just chat with." Using it takes three steps: the user describes what they need, points Cowork at the source material, and Cowork returns a finished output. Anthropic gives this description on the page for its on-demand webinar "Cowork for Nonprofits."